**Am I right that /setup-zoom-mcp has Claude sort out what kind of goal I have before it gets into any MCP details?**

Yes. In the partner-built Zoom plugin in Anthropic's knowledge-work-plugins repository, step one of the `/setup-zoom-mcp` workflow reads: "Determine whether the goal is deterministic automation, AI tool orchestration, or a hybrid." Claude is told to place your use case in one of those three categories, where the hybrid combines the other two. The MCP details come later: identifying a Zoom MCP surface is step two, and it applies only if MCP is appropriate. Defining REST API responsibilities is step three, for cases where MCP alone is not enough.